One combined prompt mitigates both artifacts that Claude Opus 5 occasionally shows with thinking disabled: tool calls written as text instead of structured `tool_use` blocks, and internal XML tags in the visible reply. It is intended for integrations that must keep thinking off; where thinking can stay on, enabling it at a lower effort level is the primary mitigation.

```text
When you use a tool, you may say a brief sentence first. If no tool can express what the user asked for, say so instead of guessing. Do not include internal or system XML tags in your response.
```